# Timeline of One Gate, from Design to Verdict

This sequence follows a single reachability gate through Stage 1 (Default Attack Surface Reduction) of the Claude Security plugin's attack-surface-analysis skill in Claude Code. A gate is a change that blocks code reachable by default but unused by default functionality.

**Design.** For an ordering bug, Claude is told to move the check for whether the input type is enabled ahead of all parsing or verification. For anything else, it is to pick the platform's smallest native always-on mechanism: an existing option, a new default-off option where none exists, a build flag, or a server rule. Custom frameworks are resisted, since small gates are easier to review and adopt.

**Packaging.** The gate becomes a concrete patch file under the stage's gates/ directory. Advice alone is not enough, and the user's checkout is left unedited.

**Review.** Before validation, the patch is reviewed adversarially, because it is new code that can introduce bugs, including memory-safety bugs.

**Validation.** The claim that the gate changes no default behavior goes to a clean agent, a separate validator that sees none of Claude's trace, notes or reasoning. It gets the claim, its coordinates, the gate patch and regression.patch, the regression suite. That suite must be finished before the claim is sent, and if it changes later, the report says what changed. A claim about every gate comes with every gate's patch.

**Verdict.** A refuted gate is dropped or reworked; either way its file takes a `refuted-` name and the report marks it as not to be applied. A rework is a new patch file judged by a fresh clean agent. A gate left unresolved is delivered with an `unresolved-` name and counted nowhere.

**Afterwards.** The report warns that a later rewrite by the user or a maintainer is new code and needs the same review.